Users of Chloe's legal-research dashboard stare at a spinner until each agent event arrives whole. To show the newest activity first, her Python backend also fetches an entire list and flips it. The agents run on Claude Managed Agents.

Two Anthropic Python SDK releases matter here. Version 0.115.0 (2026-06-30) added support for Managed Agents event delta streaming and reverse pagination, which match her two problems. It also added agent overrides, vault credential injection scoping, and agent and deployment webhook events. Version 0.118.0 (2026-07-22) followed with support for Managed Agents model effort, initial session events and threads delta streaming.

Chloe upgrades to at least 0.115.0 for event deltas and reverse pagination. Delta streaming for threads was a separate, later addition, so she needs 0.118.0 if her dashboard streams threads.